**Q: If I leave notes for teammates as HTML comments in CLAUDE.md, will Claude read them in Claude Code?**

That depends on how the file reaches Claude. Claude Code 2.1.72 (March 10, 2026) changed HTML comments in CLAUDE.md to be hidden from Claude when the file is auto-injected. A comment looks like this:

```
<!-- Note for teammates: review this list next sprint -->
```

The exception is the Read tool. When CLAUDE.md is read with that tool, the comments remain visible. Two practical points follow. Instructions that Claude should get from the auto-injected file belong outside comments, and a comment is not a way to keep text permanently out of Claude's view.